**If I turn off my monthly recap in Claude, do I lose my quiet hours and break reminder too?**

No. Turning the monthly recap off does not clear them. Break reminders, which nudge you after a set amount of daily time with Claude, and quiet hours, which add light friction during times you reserved, work independently of the recap. You can also set them without ever opening it. The older Settings layout does show a "Set quiet hours and breaks" link on the recap (Settings > Reflect), but the controls don't depend on it. Manage them at Settings > Wellbeing, or Settings > Time and focus in the older layout. Both are in beta on Free, Pro, Max, and Ultra plans.